**I assumed `CLAUDE_CODE_MCP_STARTUP_WAIT_MS` makes the first turn wait for all our MCP servers, HTTP ones included. Is that right?**

That assumption is wrong. In a Claude Code self-hosted environment (public beta on Team and Enterprise plans), the first turn waits, once the message has arrived, up to 2 seconds for stdio MCP servers that are still connecting. Setting `CLAUDE_CODE_MCP_STARTUP_WAIT_MS` in the runner's environment adjusts only the length of that wait; the set of servers it covers stays the same. It requires Claude Code v2.1.274 or later. Any time spent in this wait delays the first reply. HTTP and SSE servers are handled by a separate wait at session startup, which you trigger with `alwaysLoad: true` on the server or `MCP_CONNECTION_NONBLOCKING=0`.